The memory tool, tool use examples, the code execution tool, the web fetch tool, and the web search tool could all be used on the Claude API with no beta header as of February 17, 2026. A beta header is the request header that enables a beta feature. Fine-grained tool streaming had reached the same state earlier, on February 5, 2026, and for that feature the change applied to every model and platform.